R1 through R7 are the first seven of the 12 eval tasks in Anthropic's StockPilot workshop (Code with Claude 2026), which evaluates an inventory-management agent. R1–R5 cover lookup, list, purchase order, lead times and adjust, and together they test basic correctness on reads and writes. R6–R7 are a reorder recommendation and a 14-day forecast. The outcome at stake in those two is ordering the right amount in routine cases.